Mode `0400`, owner `65532`, group `65532`: a new connect token file gets these settings on a Docker Compose install of a Claude Enterprise MCP tunnel. In the deployment directory, the following prompts for the token, installs it, and lists the result.

```bash
(
  sudo -v && printf 'Connect token: ' && read -rs TOKEN; echo
  [ -n "$TOKEN" ] && printf %s "$TOKEN" |
    sudo install -m 0400 -o 65532 -g 65532 /dev/stdin data/connect-token &&
    sudo ls -l data/connect-token
)
```

Look for an up-to-date timestamp and a nonzero size in the `ls -l` line. The file that it describes is `data/connect-token`.